Claude Opus 5.6 (`claude-opus-5-6`) offers a context window of 1M tokens and a max output of 128K tokens, where the output figure is the limit for the synchronous Messages API. It accepts text and images and returns text. Relative to the current Claude lineup, its latency is rated Moderate. October 2026 is both its training data cutoff and its reliable knowledge cutoff.